A user who has Claude assemble a package of skills, commands, and connectors, and then looks for it in Anthropic's plugin directory, will not find it listed there. The package stays on the account of whoever made it, because it was built for that person. This is how **Create with Claude** works in claude.ai and the Claude desktop app: it produces a plugin for its creator, and getting into the directory takes a submission of its own.